**Threat model entry: an unintended route to every file on Docker Compose**

**System.** A self-hosted Claude Managed Agents server on Docker Compose, with the Files API (in preview) backed by a bucket. The bucket holds the contents of client uploads and of the outputs that agents write under `/mnt/session/outputs`.

**Intended access.** The server limits files by role. Administrators reach all of them. People with the `developer` or `user` role are restricted to their own uploads and the files of sessions that they can read. The server API key sits at the administrator level for files: a request made with it can reach any file.

**Threat.** The host has a cloud role, and the simplest setup grants that role access to the bucket. Code in a session could take the role. With it, the code would reach every file, which is the scope that the role rules give only to administrators and the server API key.

**Mitigation.** Don't use the host's cloud role for the bucket. Give the bucket its own credential and pass that credential to the server.

**Scope of this entry.** The separate credential is required for a bucket on Docker Compose. On Kubernetes, the setup steps grant bucket access to the server's workload identity.

**Review questions.**

- Does the host's cloud role still have any access to the bucket?
- Which jobs and people hold the server API key, given that it reaches every file?
- Who has the administrator role, and does each of them need full file reach?
- Does any other deployment have access to this store? Only this one should.